Half a day into hand-writing permission JSON, the only engineer at a bike-rental company still has no working role for her damage-report summarizer. She calls Claude through Claude Platform on AWS, the Anthropic-operated Claude API reached through an AWS account, and her access needs are ordinary.

She can skip the custom IAM policy. AWS provides five managed policies, ready-made sets of permissions, for common access patterns on this platform: `AnthropicFullAccess`, `AnthropicReadOnlyAccess`, `AnthropicInferenceAccess`, `AnthropicLimitedAccess` and `AnthropicSelfHostedEnvironmentAccess`. She checks the actions each one grants in Anthropic's IAM actions reference and gives the role the policy that matches.

Every principal that calls the API also needs `sts:GetWebIdentityToken` and `sts:TagGetWebIdentityToken`. The Full, Limited and ReadOnly policies already include both. A custom policy remains useful for specific rules, such as allowing real-time inference while denying batch processing, and it must grant those two actions itself.